**Glossary: terms for building agents with Anthropic-provided tools on the Claude API**

**Harness.** The developer's application code around Claude. It receives the tool calls that Claude emits and handles them.

**Client-side tool.** A tool that Anthropic specifies and the harness runs. The name, the schema and the pattern in which Claude uses the tool all come from Anthropic, along with reference implementations, but execution belongs to the developer.

**Server-side tool.** A tool whose execution takes place entirely on Anthropic infrastructure. The developer's only job is to declare it in `tools`; Claude handles the rest.

**Text editor tool.** The client-side tool for tasks in which Claude has to read or change files. Claude views, creates and edits files, and each of those operations passes through the developer's implementation. Anthropic provides a reference implementation for it, as it does for the bash tool, which is the client-side tool for shell commands.

**Web search / fetch.** Server-side tools that reach information Claude could not have learned in training. They cover material that is newer than the training cutoff, such as news, current events and recent docs, and also the content of one specific URL. Claude supplies the query or the URL, Anthropic carries out the request, and the returned results include citations.

**Computer use tool.** The tool for GUIs, web apps and other visual interfaces. Claude sees the interface by taking screenshots and acts on it by issuing mouse and keyboard commands. It can be client-side or server-side, because the environment has two possible homes.

**Self-hosted and Anthropic-hosted.** The two hosting options for a computer use environment. Self-hosted means that the developer runs the environment, and Anthropic-hosted means that Anthropic does.